Subagents, dynamic workflows and advisors are three mechanisms of multiagent orchestration in Claude Managed Agents (beta). The first two hand work off. With subagents, the session's agent delegates each task itself and reads the report that comes back. With a dynamic workflow, it writes a program that runs many agents in the background and merges what they produce. An advisor is different: the agent keeps the work and consults another model for guidance. Amazon Bedrock offers neither advisor models nor the `multiagent_20261001` type that combines all three.